No token or key belongs in the place where a Claude Managed Agents agent names its MCP server; credentials are kept in a vault. The agent definition records only where the server is and what to call it, and a tools entry points back to it by that name. In Ruby these are two arguments to the beta method `client.beta.agents.create`, with `"github"` as the link between `mcp_servers:` and the `mcp_toolset` entry in `tools:`.

```ruby
mcp_servers = [{type: "url", name: "github", url: "https://api.githubcopilot.com/mcp/"}]
tools = [{type: "mcp_toolset", mcp_server_name: "github"}]

agent = client.beta.agents.create(
  name: "GitHub Assistant",
  model: :"claude-opus-5-6",
  mcp_servers: mcp_servers,
  tools: tools
)
```